**One call, one answer**

A sheet music app transcribes recordings slowly, first answering Claude with "transcription in progress" and delivering the notes afterward. A Messages API error's fix asks the developer to turn one of these async calls into an ordinary call, meaning a call with a single final result.

Start by ending the call if it's still running: wait for its final result or end it yourself. Then, in `messages`, replace the call's first result with one final result holding the output Claude should keep, here the transcribed notes. Leave out the "in progress" wording. The call's late results, the ones that arrived afterward, are removed too. Since the fix named one call, the other transcriptions can stay async. On a message thread, edit your own copy and replay it in a new create request.